**Q: I saw that TRY, the Norwegian agency in one of Anthropic's Claude customer stories, is really a group of several companies. Is that right, and what are they called?**

Yes. TRY is an advertising and marketing group with a diverse portfolio. Anthropic's case study on TRY's use of Claude Enterprise names six of its companies: TRY Reklame, TRY Råd, TRY Opt, TRY Dig, TRY Design and TRY Studio. That list is not complete, since the case study ends it with "and more." Together these businesses serve clients who, as the case study describes them, increasingly demand faster turnaround and more comprehensive deliverables.